Timetable updates for a city bus app pass through a conflict checker that needs several minutes. The developer assumed that an agent on `claude-opus-5-6` would sit still until the checker answered, then saw a deploy call arrive while it was still going.

That ordering comes with async tools on the Claude Messages API. Once the application answers the checker's call with a `tool_result` whose `status` is `"running"`, Claude keeps working, and it can call a deploy, refund or payment tool before the approval or check behind it has passed. The main safeguard is the application's own code, not how Claude interprets a result. The function behind the deploy tool should read the checker's verdict from the application's records and refuse the call, for example with `status: "failed"`, until that verdict is a pass.